**Q: In demos, my Claude Opus 5.6 refactoring agent starts calling tools with no word about what it intends. What wording gets a plan out of it first?**

Claude Opus 5.6 can do this in agentic coding. Add the following to your system prompt:

```text
Before you start, tell the user in a sentence or two what you plan to do. While you work, give the user a short update alongside your next tool call whenever you start a major new part of the work, change your plan, or launch something slow.
```

With this text in place, Anthropic's testing found that the model reliably shared its plan first, at a cost of about 10 percent more output tokens. Make the change in new conversations only, since editing a system prompt mid-conversation can return a 400 error.